`initial_events` must hold at least one starting event on a Claude Managed Agents (beta) scheduled deployment, and either `user.message` or `user.define_outcome` qualifies. The list also accepts `system.message`, which is a difference from sessions: a session's `initial_events` does not take that type. A minimal valid value in JSON looks like this:

```json
"initial_events": [
  {"type": "user.message", "content": [{"type": "text", "text": "Run the weekly compliance scan."}]}
]
```